**We use the HIPAA configuration. Is Claude Code on my phone covered by the BAA? What about through our gateway?**

Neither is covered. Under the HIPAA configuration, Anthropic's Business Associate Agreement (BAA) does not extend to Claude Code in the Claude mobile app. It also excludes Claude Code that is routed through a gateway or through a third-party cloud provider. The configuration applies to local sessions in the Claude Code CLI or the Code tab in Claude Desktop with a Claude for Enterprise account, and cloud sessions and Remote Control are added only when the unified HIPAA configuration is applied and an Owner has the feature turned on. For the complete list of Eligible Services, check Anthropic's HIPAA Implementation Guide at trust.anthropic.com.